**Yearly key rotation on a CMEK workspace**

*Q: We rotate keys every year, usually by creating a brand-new key and retiring the old one. Will that routine work for the customer-managed key on our Claude Platform workspace?*

Not on the same workspace. A customer-managed key (CMEK), the key you hold in your own key management service for Anthropic to encrypt your data with, is attached permanently. You can't detach it, and you can't swap in a different key.

What Claude Platform does support is rotating the key material within the same key, which needs no change in the Claude Console. If your routine really calls for a separate new key, create a new workspace and attach the new key there.